Everything in the campground-reservation assistant's Cloud Run deployment looks right, yet trading its Google-signed identity token for Claude API access keeps failing. The developer built the token request by hand, with only `?audience=https://api.anthropic.com` on the metadata server URL.

That trade is Anthropic's Workload Identity Federation (WIF) exchange. On the Google Cloud side, its most frequent cause of failure is a token with no `email` claim, the field holding the Google service account's readable address. The federation rule, which defines the tokens Anthropic accepts, is meant to match `email` alongside `sub`. Appending `format=full` to the request makes the metadata server include the claim:

```text
GET http://metadata.google.internal/computeMetadata/v1/instance/service-accounts/default/identity?audience=https://api.anthropic.com&format=full
Metadata-Flavor: Google
```

After the change, decode the new token, confirm that `email` equals the address in the rule, and run the exchange again.